**Jared Sires as GTM Architect**

Jared Sires joined Anthropic in 2024 and had worked as an account executive before he began building Claude-powered sales tools. Anthropic's June 5, 2026 article "How one Anthropic seller rebuilt his team's workflows with Claude Code" reported that his role had changed alongside that tooling. As a GTM (go-to-market) Architect, he sat in design conversations with product engineers, and he helped shape new tools for Anthropic's sales team.